`generate(prompt, task, context="")` is the generator step of the Python evaluator-optimizer recipe in the Claude Cookbook (December 2024). It joins the generator prompt, the optional context and the task into one string, omitting the context when it is empty. It sends that string with the helper `llm_call`, then uses `extract_xml` to read the `<thoughts>` and `<response>` tags and returns `(thoughts, result)`. The recipe's version also prints both values.

```python
def generate(prompt: str, task: str, context: str = "") -> tuple[str, str]:
    full_prompt = f"{prompt}\n{context}\nTask: {task}" if context else f"{prompt}\nTask: {task}"
    response = llm_call(full_prompt)
    thoughts = extract_xml(response, "thoughts")
    result = extract_xml(response, "response")
    return thoughts, result
```